Employees left to experiment with Claude on their own, without guidance, tend to come away underwhelmed. Admins prevent this by preparing starter use cases for each role and putting champions in charge of users' first sessions; the pitfall avoided is called first-impression failure. A related mistake is stopping once IT has turned on access and emailed an announcement, when bringing Claude to an organization is really a program that needs change management. Claude Academy's playbook labels that one "Launch ≠ enablement."